**Our Claude agent lost its context halfway through a week-long refactor. Can memory help it recover?**

*We use the memory tool already, but the agent had only written a few random remarks, and the next session couldn't tell where things stood.*

It can, provided the files are designed in advance. The memory tool gives Claude a `/memories` directory of files that persist between sessions, stored by your application. For software projects that span several agent sessions, decide up front which memory files exist and what each one holds, instead of letting notes pile up ad hoc while the work happens. Set up that way, memory works as a recovery mechanism: whenever a new session begins, it resumes from the state that the last session recorded.